What Worked and What Needs Improvement are two paired parts of a report from the performance-report skill in Anthropic's Marketing plugin. What Worked presents the top 3-5 wins with specific data, a hypothesis about why they performed well, and how to replicate or scale them. What Needs Improvement presents the bottom 3-5 performers, again with specific data, along with hypotheses for the underperformance and recommended fixes.